**Q: Someone told me server-side tools can't be zero data retention, so tool search is out. True?**

Not for this one. The tool search tool on Claude Platform is eligible for zero data retention (ZDR), with one caveat: restrictions apply to Covered Models. It is indeed a server-side tool that Anthropic runs, but the search works on the tool definitions contained in your request. Those definitions are searched in memory for each call, and nothing is stored after the response is returned. So being server-side and being ZDR eligible go together here, as long as you account for the Covered Models restrictions on the model you use.